The head of a three-person research team asks an administrator how many cloud Cowork sessions his staff own. The administrator filters by their user IDs, and the manager points out that sessions owned by an automated agent are missing from the result.

That is how the filter works. On the Compliance API's `GET /v1/compliance/apps/sessions/remote`, which lists remote sessions (Cowork sessions in Anthropic-managed cloud environments), `user_ids[]` accepts from 1 to 10 user IDs and matches on the session's owning user. Whenever it is set, agent-owned sessions are left out.

```http
GET /v1/compliance/apps/sessions/remote?user_ids[]=<USER_1>&user_ids[]=<USER_2>&user_ids[]=<USER_3>
```

To see agent-owned sessions, the administrator sends a request without `user_ids[]`. A team of more than 10 people needs several requests, since 10 is the maximum per request.